Sharing objects between threads in a Ruby program that uses the Claude API raises the question of which ones are guarded by locks. The default answer in the Anthropic Ruby SDK is that a class has no lock around its underlying data structure, except where something else is specified for it. Thread safety is stated for instances of `Anthropic::Client`, and the no-locks rule applies to the SDK's other classes.